**Why Claude Code may ask the user even though a permission hook exists**

A user can be asked for permission, or a `claude -p` run can refuse, even when a hook is set up to answer permission requests. One cause is settings level. On January 6, 2027, Claude Code 2.1.361 limited what a `PermissionRequest` hook may answer for: only ask rules and `PreToolUse` hooks at the same settings level as the hook, or at a lower one. Anything outside that range is not answered by the `PermissionRequest` hook.